# created_at in Get Chat Project Usage

`created_at` appears on every row returned by the Claude API's Get Chat Project Usage endpoint and gives the time the chat project was created, formatted as an RFC 3339 timestamp:

```json
{ "created_at": "2019-12-27T18:11:19.117Z" }
```

Its type is string or null. It is null if the project was deleted before attribution was recorded. The endpoint is open to organizations on a Claude Enterprise plan, using an API key with the `read:analytics` scope.